Oliver, a front-end developer, tries to book the team's room in Claude Code and finds that the message sent to Claude asks for a room on "next". No error appeared. This is what he typed:

```plaintext
/mcp__rooms__book_team_meeting next Monday
```

The command runs an MCP prompt, a saved message on an MCP server that takes a `day` argument. Claude Code splits whatever is typed after the prompt at each space. It therefore gave `book_team_meeting` only the word `next` and dropped `Monday` without a warning, leaving a message that contains no real date.

An argument value with a space in it needs quotes around it. Oliver can add them, or he can use a value that has no spaces, which needs no quotes:

```plaintext
/mcp__rooms__book_team_meeting 2027-03-01
```